A flower delivery company has a script that adjusts its Claude workspaces. To change the fallback location for model runs, the script's author planned to look up the permitted locations first and resend them, fearing they would otherwise be wiped.

The extra step isn't needed. Through the Admin API, a workspace's inference geo restrictions are two fields: `allowed_inference_geos`, the geos the workspace can use, and `default_inference_geo`, the fallback for requests that omit `inference_geo`. Both go inside the `data_residency` object of a Create Workspace or Update Workspace request.

In an update, a field left out keeps its value, so the body can carry just one of them:

```json
{
  "data_residency": {
    "default_inference_geo": "us"
  }
}
```

The allowed geos stay as they were. The new default must be one of those allowed geos for the setting to be valid.